The `deadlines` skill, invoked as `/deadlines` or `/legal-clinic:deadlines`, belongs to the legal-clinic plugin in Anthropic's claude-for-legal GitHub repository. It tracks case deadlines for law school clinics, where students supervised by clinical professors provide free legal services, and it serves as the clinic's central operational record. Its description says to use it when a student or supervisor needs to add a deadline, ask what's due this week, get a deadline report, or update a case deadline.